**Q: TypeScript. A `z.record()` field for translations keyed by language code is empty in every Claude response, and nothing throws. What am I missing?**

The SDK sends a dictionary field as an object with no keys, so with Claude structured outputs it comes back as `{}` and no error is raised. Python's `dict[str, float]` fails in the same silent way.

There are two fixes. If you know the languages in advance, list them as named properties. If you don't, model the field as an array of `{key, value}` items:

```json
{
  "type": "array",
  "items": {
    "type": "object",
    "properties": {
      "key": {"type": "string"},
      "value": {"type": "string"}
    },
    "required": ["key", "value"],
    "additionalProperties": false
  }
}
```

Convert the array to a lookup object after parsing.